**Why a downloaded Artifact version is named `.txt`**

A single-file Artifact version from the Claude Compliance API is always offered as `{artifact_id}-{version_id}.txt`, regardless of what it contains, while a ZIP archive is offered as `{artifact_id}-{version_id}.zip`. That name is carried in the RFC 5987 header `Content-Disposition: attachment; filename*=utf-8''<name>`. The stored MIME type of a single file appears in `Content-Type`, which reads `application/zip` for an archive. Responses from this endpoint, `GET /v1/compliance/apps/code/artifacts/{artifact_id}/versions/{version_id}`, also carry `Cache-Control: no-store, private`.